**Worked example: a weekly marketing report in unified Claude**

Priya works in marketing at a company on Claude Enterprise that has moved to unified Claude, where chat and Cowork are a single experience. She no longer picks one or the other before typing. Every conversation starts the same way, and Claude decides whether her request is a quick question or a bigger task.

Her first message of the morning asks for a shorter way to phrase a headline. That is a quick question, and she gets a quick answer.

Next she shares the week's campaign results on her computer and writes:

> Create a weekly report from these results, flag anything that slipped, and put the highlights in five slides.

This request needs files, so Claude treats it as a bigger task. When work calls for code or files, Claude does the whole job and hands back a finished document, analysis or deck for review. Priya did not have to label the request as a task.

She leaves her desk for a meeting. The task runs in the cloud, so stepping away is fine, and she can check on it from her phone or pick it up on the web, provided her organization allows that.

Back at her desk, she reviews the slides and wants the items that slipped moved to the front. She asks for that edit in the same conversation.

Since the report is due every week, she finishes by asking Claude to run the same task on a schedule. This last step works only if her organization has turned on scheduled tasks for her.